**Q: I'm a first-year grad student with one narrow question about a gene, and I want an answer with references. Which FutureHouse agent is meant for that?**

Crow fits that job. It is FutureHouse's general-purpose AI agent, and it specializes in literature search and precise answers. Given a specific scientific question, Crow gathers scientific sources, evaluates the evidence using Claude and generates a scholarly response with citations. It follows a systematic workflow that runs from gathering information through to delivering the final answer. Crow is one of four agents that FutureHouse, a nonprofit advancing research automation, built for different stages of the scientific process. Falcon, a sibling agent, is the one designed for deeper analysis and full reports.